Turning off Anthropic Human Review for a workspace has a permanent side effect in the organization that carries Enterprise Frontier Safeguards (EFS) customer traffic. Enabling EFS has the same effect, as does attaching a bucket or customer-managed key, though Anthropic can refuse either attachment while Human Review stays on. Merely registering a bucket doesn't. In new and existing workspaces alike, the effect is that Access Transparency, the Compliance API record of Anthropic personnel accessing your data, turns on. This holds across Claude Platform, Claude Platform on AWS, and Claude Models on Google Cloud (Anthropic managed).